A translation service written in Java has two code paths. Ordinary documents go through `client.messages()`, while an experimental path calls `client.beta().messages()`. The developer hoped to write a single helper that turns either streamed reply into a finished message, and is unsure which class belongs where.

The Anthropic Java SDK offers one stream accumulator for each Messages client. An accumulator is the object that receives streaming events and builds the final message from them, with its content, tool calls, stop reason and usage. The pairing is:

- `client.messages()` goes with `MessageAccumulator`.
- `client.beta().messages()` goes with `BetaMessageAccumulator`.

For the translation service, this means the ordinary path keeps `MessageAccumulator` and the experimental path uses `BetaMessageAccumulator`. The choice follows from the client that opened the stream, and on neither path should the text deltas be joined by hand.